`display` is the field of the Claude API `thinking` parameter that opts in to thinking summaries. It defaults to omitted on Fable 5/5.1/5.2, Mythos 5/5.1/5.2, Opus 4.7+ and Sonnet 5+, which leaves thinking text empty. Setting it to `"summarized"` brings summaries into the stream, as this TypeScript SDK call to Claude Opus 5.6 shows.

```typescript
const stream = client.messages.stream({
  model: "claude-opus-5-6",
  max_tokens: 64000,
  thinking: { type: "adaptive", display: "summarized" },
  messages: [{ role: "user", content: "Analyze this problem" }],
});
```